Code that tries to stop a memory curation job in Claude Managed Agents may find that the job has already ended, and the outcome depends on how it ended. If the job, known as a dream (research preview, Claude API), finished as `completed` or `failed`, the cancel request gets a 400. If an earlier request had already set it to `canceled`, the repeat changes nothing. A second archive request on an archived dream is treated the same way. Both of those repeats are idempotent no-ops.